`inferenceBedrockBaseUrl` and `inferenceVertexBaseUrl` gained a consent step in Claude Desktop v1.30096.1 (2026-08-13), for third-party (3P) deployments. It affected only users who had entered the bootstrap server URL themselves, in Settings or a local config file. Those users were asked once to allow a Bedrock or Vertex endpoint delivered by that server before it took effect, with the same prompt `inferenceGatewayBaseUrl` already showed. Managed deployments, where device management set the bootstrap URL or `trustBootstrapDelivery: true` was in place, saw no change.